**We never bothered making extra workspaces, so our team's custom Claude Skills all live in the default one. Only the few people we invited can see them, I assume?**

That assumption doesn't hold for the Default Workspace. Two groups can use it in addition to any workspace they were explicitly added to: every service account in your organization, and every user whose organization role allows API access.

Since any API key with access to a workspace can read, use, and delete all custom Skills uploaded there, the Default Workspace gives those Skills a wide audience. For Skills that need to be kept separate, create a dedicated workspace, upload them there, and access it only with keys scoped to that workspace.